**Q: What's wrong with a skill asking "Ready to proceed?" before it sends emails? It's still asking permission.**

In Anthropic's Small Business plugin, the build-agent skill's gotchas file treats that wording as a failure called a vague gate. A gate is the pause where a skill asks the business owner for approval, and "I've prepared the emails. Ready to proceed?" asks the owner to approve something invisible. The damage also spreads: the first time such an approval goes wrong, every gate in the plugin loses credibility.

A good gate states four things: the count, the recipients, the amounts, and the account it sends from. The file's reasoning is that "Consent needs to be informed to be worth anything."